Inference hooks, a Claude Enterprise feature, let an organization's administrators set up a policy check on requests. A denied request shows in Claude Code as an `API Error:` line carrying the denial message, which ends with the instructions the administrators configured or, by default, tells the user to contact them. Claude Code doesn't re-send the request to the same model or to a fallback model, because the denial is about the request's content rather than the model. Before v2.1.239, it could re-send a denied request, without streaming or on a configured fallback model, before showing the denial.